**`client.organization.rateLimits.list` (Anthropic TypeScript SDK)**

`client.organization.rateLimits.list` lists the rate limits of an organization. It takes a parameters object, sends a GET request to /v1/organizations/rate_limits and returns an `OrganizationRateLimitsPageCursor`. The `client.organization.rateLimits` resource has no method other than `list`, so it offers no `retrieve`, `update` or `delete` call.

```ts
client.organization.rateLimits.list({ ...params }) // -> OrganizationRateLimitsPageCursor
```